"Switch models when a message is flagged" is the toggle that controls automatic model switching for Claude Fable 5.2, Fable 5.1, and Fable 5. It is found under Settings > Capabilities, or under Config > MODEL & OUTPUT in Claude Code. It is on by default and can be turned off at any time. With it off, a blocked request pauses the conversation instead of moving to another model. The user can then edit the message and retry on the same Fable model, or manually send the same message to a less capable model.